Token counting on the Claude API (`messages/count_tokens`) produces an estimate, not a guaranteed figure. It reports a total of input tokens for a message that has not been sent yet. In some cases, the actual number of input tokens used when the message is created might differ by a small amount. An application that fits prompts to a target length should read the returned `input_tokens` value with that possible difference in mind.